When a URL is copied into a Claude Managed Agents web tool filter, it has to be reduced to its hostname first. Remove the `https://` prefix, any port such as `:443`, and any leading `*.` wildcard, so that `example.com` remains. Two variations are tolerated: `Example.com` is treated the same as `example.com` since case is not significant, and `example.com/` is accepted because a single final slash is disregarded. This format governs `blocked_domains` and `allowed_domains` on both `web_fetch` and `web_search`.

```json
{
  "type": "web_search",
  "name": "web_search",
  "enabled": true,
  "blocked_domains": ["ads.example.com"]
}
```